**Where do I go to take an admin out of a Claude Enterprise organization? I have an Enterprise Admin API key ready.**

Go to the claude.ai organization settings page at https://claude.ai/admin-settings and remove the admin there. The key won't help with this job: the Claude Admin API can't remove admins from a Claude Enterprise organization.

The mix-up is understandable, because an Enterprise Admin API key, which is created in claude.ai, does reach the members and invites endpoints. Removing an admin through the API is possible only in Claude Console organizations, where it needs the right credential, and even there a few organizations get a 400 error with any credential.